The k12-lesson-differentiation skill, published in Anthropic's anthropics/k12-teacher-skills repository, includes a check after rendering on its Word path, where documents are delivered as Word files. Claude lists `$OUTPUT_DIR`, the output directory, and confirms that every document has both its `.docx` and its `.html`. If either one is missing or tiny, Claude reruns the script:

```bash
bash scripts/render_all.sh differentiation.json "$OUTPUT_DIR"
```